**Q: The seconds bounce around between runs of our Claude API message thread experiment. Is there a steadier number?**

Request bytes per call vary far less than seconds do, so put them beside your timings. A message thread lets calls after a conversation's first send only their new messages, and bytes show directly whether that happened. A useful result has three parts:

- Time to first token (TTFT) over the calls after a conversation's first, with failed continues and retries counted in.
- Request bytes per call.
- The count of large requests after the first call, since a continue that can't go on sends the whole conversation again.

Bytes accompany TTFT and don't replace it.